**`extraKnownMarketplaces`: announced auto-update default**

Managed `extraKnownMarketplaces` entries are the subject of an advance notice in the Claude Code 2.1.331 changelog. It announced that plugin marketplaces listed there will auto-update by default in a future release, on or after November 30, 2026. Version 2.1.331 itself only gave notice of the change. To opt a marketplace out, set this on its entry:

```json
"autoUpdate": false
```